**Checklist request: Claude Managed Agents (beta), `multiagent_20261001` coordinator, dynamic workflows staying on, and only workers I defined ahead of time. What do I set?**

Three things:

1. `subagents.inline_agents` to `{"type": "disabled"}`. Inline agents are the ones the coordinator defines itself, and they are enabled by default.
2. `inline_agents` under `workflows` to `{"type": "disabled"}` as well, because the first setting alone isn't enough while workflows are on.
3. `workflows.predefined_agents`, listing your workers.

Avoid the shortcut `subagents: {"type": "disabled"}`, which also turns off the roster of agents you chose. Since workflows remain on, the coordinator's `system` prompt should also carry a line saying when to start a workflow run, and that line should be conditional.